Mei maintains a Model Context Protocol (MCP) SDK and has put much of her effort into its client side. Looking at the first automated checks planned for SDK ratings, she notices they exercise server features and asks why.

The reasoning appears in SEP-1730, the MCP SDK tiering proposal created on 2025-10-29. A comprehensive conformance testing proposal was being developed and would take time to implement, so SEP-1730 introduced simplified conformance tests as an interim, automated way to check whether an SDK has a full set of features. These tests were to start from the server feature set for two reasons: there are many more MCP servers than clients, and the vast majority of developers who use SDKs are server implementers.

To prepare for those simplified tests, Mei would concentrate on her SDK's server features. SEP-1730 is Final and historical, so she should confirm present requirements in the current specification.